**Claude Code on desktop: the February 20, 2026 update**

The Claude Code on desktop update that Anthropic announced on February 20, 2026 added four kinds of capability. Users can preview running apps, have their code reviewed automatically, let Claude auto-fix and merge pull requests (PRs), and switch between desktop, mobile and the command-line interface (CLI). According to Anthropic, these changes help close the development loop, taking a developer from writing code to merging PRs in one place. The company also said the updates mean less time spent on the toil around code.